A data analyst, Femi, has an agent that downloads monthly rainfall spreadsheets. He named `/task/downloads` in his file settings and expected two things: files appearing in that folder, and the model learning where each one was saved. Neither happened.

He is using `BetaLocalFilePolicy`, the file policy that the Anthropic Python SDK ships for the browser toolset (`browser_toolset_20260801`):

```py
BetaLocalFilePolicy(upload_roots=["/task/uploads"], download_dir="/task/downloads")
```

The `download_dir` parameter does not move downloads. It bounds the download paths that the model may see, and it does so only when `expose_download_paths=True` is set. Femi makes two changes. He points his driver, the class that controls the browser, at `/task/downloads` so that files are saved there, and he sets `expose_download_paths=True` so that the model may see paths within that directory. He keeps the directory outside every upload root and away from the model's other tools.